**Which HTTP library does the `anthropic` package use?**

*I've always assumed it's `httpx`. We have a shared, preconfigured `httpx` client for all outbound traffic, and I planned to hand it to the Claude client too.*

That plan won't work as it stands. The Anthropic Python SDK sends its requests with `httpx2`, a fork of `httpx` with a compatible API. The two are separate packages, and the `http_client` argument accepts only an `httpx2` client. A client from the `httpx` package raises a `TypeError`.

Customization is still supported: proxies and transports are configured on an `httpx2` client that you pass as `http_client`. Build it with the SDK's `DefaultHttpxClient` class (or `DefaultAsyncHttpxClient` for async code) rather than a raw `httpx2.Client`, which keeps SDK defaults such as timeouts and connection limits.